A mobile banking app's release engineer wrote instructions that help Claude draft release notes. They work for his own requests, but he is the only person who has tried them, and his colleagues phrase requests differently.

His instructions are an Agent Skill, a `SKILL.md` file that Claude reads when it becomes relevant, and gathering team feedback is part of developing one. He shares the Skill with teammates and observes their usage. Then he asks three questions:

- Does the Skill activate when expected?
- Are the instructions clear?
- What is missing?

Incorporating the answers addresses gaps in his own usage patterns. If teammates report that the Skill does not activate, he reviews its `name` and `description`, which Claude uses when determining whether to trigger it.